Two things stand between a library-catalog assistant and its test lab: requests must go to a stand-in server on port 8083 rather than the usual address, and traffic has to leave through the lab's proxy.

Both are constructor settings in the Anthropic Python SDK. The `base_url` argument names the server, and the `http_client` argument takes a `DefaultHttpxClient` configured with `proxy`:

```python
from anthropic import Anthropic, DefaultHttpxClient

client = Anthropic(
    base_url="http://my.test.server.example.com:8083",
    http_client=DefaultHttpxClient(
        proxy="http://my.test.proxy.example.com",
    ),
)
```

If the developer would rather keep the server address out of the code, the `ANTHROPIC_BASE_URL` environment variable sets the base URL too. One interaction deserves attention before adding more options: when `DefaultHttpxClient` is given both `proxy` and `transport`, requests travel through the proxy and the transport is not used.